A contractor porting a Zoom meeting assistant to a new server is sure her hashing code is right, yet Zoom keeps rejecting the proof of identity that her app sends when it connects. She needs a list of small mistakes to rule out.

The Zoom RTMS troubleshooting guide in the partner-built Zoom Plugin for Claude (anthropics/knowledge-work-plugins) gives four checks for a rejected handshake signature:

1. Use the correct clientId, which is not the app name.
2. Use the correct clientSecret.
3. Leave no extra spaces in the message.
4. Use hex output rather than base64.

Each check maps to a part of the signing code:

```javascript
const message = `${clientId},${meetingUuid},${streamId}`;
const signature = crypto.createHmac('sha256', clientSecret)
  .update(message)
  .digest('hex');
```

A space after any comma in `message` fails the third check, and a base64 digest fails the fourth. An incorrect signature shows up as a handshake failure with `status_code` 3.